Beatriz administers a shared catalog to which many teams add plugins. She wants staff to see only the two plugins she has reviewed, and she is tired of editing the configuration each time a new one appears.

In a Claude Desktop on 3P plugin marketplace entry with `"installationPreference": "by_plugin"` (Claude Desktop 20.3155.0 or later), each plugin gets a level under `plugins`. The special key `"*"` sets the level of every plugin that isn't named:

```json
"installationPreference": "by_plugin",
"plugins": {
  "deploy-guard": "required",
  "expense-policy": "available",
  "*": "not_available"
}
```

Here Claude Desktop hides every unnamed plugin and stops loading it for users who already have it. If Beatriz leaves `"*"` out, users can install the unnamed plugins themselves, unless `marketplace.json` on a trusted origin sets another level. A plugin whose name she misspells also falls back to the level of `"*"`.